A vendor of finance software has connected Claude to its product, yet customers complain that Claude skips the approval step, asks about categories it could have defaulted, and pastes raw responses. The team keeps emailing customers a prompt to copy in.

A Claude plugin solves this by pairing two pieces. The MCP server gives Claude the product's tools. A skill, a `SKILL.md` file of instructions, tells Claude when and how to use them. With a connector alone, Claude has to work out the workflow from tool names.

The team should move its emailed prompt into the skill, covering three things:

* **The sequence:** read the receipt, call `create_report`, check the approval limit with `get_policy`.
* **The defaults:** pick the category from the merchant type, asking only if it's ambiguous.
* **Good output:** reply with the report number and approval status, not the full API response.